A terminated session is not treated as a failure when Go code drives the Claude Managed Agents session tool runner, while any other error is. The loop therefore passes over nil errors and the termination error, and fails on the rest. The termination error is `anthropic.ErrSessionTerminated`, tested with `errors.Is`, and the sequence being ranged over is `All()` on the runner returned by `client.Beta.Sessions.Events.NewToolRunner`.

```go
for _, err := range runner.All() {
    if err == nil || errors.Is(err, anthropic.ErrSessionTerminated) {
        continue
    }
    panic(err)
}
```